# What enters the communications log and what stays out: a comparison

In the legal-clinic plugin of Anthropic's claude-for-legal repository, the `/client-comms-log` skill maintains one file per case for a law school clinic:

```
~/.claude/plugins/config/claude-for-legal/legal-clinic/client-comms/[case-id]/log.md
```

Four kinds of material show how the skill draws the file's boundary.

| Material | Relation to the log |
|---|---|
| Intake contact, linked to `/client-intake` | It is the first entry in every new case's log. |
| Client-facing summary from `/status client` | The guidance is to offer to log it. |
| Call logs and emails in a case management system | They are not pulled in automatically in v1. |
| Substantive legal analysis | It is not stored in the log. |

The first two rows concern contacts that other commands in the plugin touch. The intake contact has a fixed position as the opening entry. A status summary is handled by an offer, and the skill's reason for making it is that these summaries often go to clients.

The last two rows are both exclusions, but for different reasons. Automatic logging is absent as a matter of version: the documentation says an integration with a system such as Clio could pull in call logs and emails, and describes it as a future addition outside v1. Legal analysis is absent as a matter of purpose. The log records facts of contact and not legal strategy, so analysis lives in the intake, memo and status files.

A single intake can therefore involve two places: the contact itself opens the log, while any substantive analysis stays in the intake file.